A trivia-night app has a TypeScript client that retries declined questions on backup models. The developer wants a switch that disables this in staging, and she also considers adding the `fallbacks` request parameter to a few calls as extra insurance.

The switch is simple. The client-side refusal fallback middleware (beta), `betaRefusalFallbackMiddleware()` in TypeScript, takes its own fallback list in every SDK that has it. The entries have the shape of a `fallbacks` entry and are tried in order. The list has no default, and an empty one turns the middleware off, so staging can pass an empty list.

The extra insurance doesn't work. When the middleware handles a request that sets `fallbacks`, the SDK raises an error before anything is sent to Claude. Backup models for these calls belong in the middleware's list, with `fallbacks` left off the request.